An IT administrator at an architecture firm has a privacy question about the company's Claude for Work Team plan that no colleague can answer. She has been searching general web forums for the right contact at Anthropic and getting conflicting replies.

Anthropic points customers of its commercial offerings, such as the Anthropic API, Console and Claude for Work (Team and Enterprise plans), to two places: the Trust Center and the Commercial Terms. Together they give more information about using the commercial offerings and explain how to contact Anthropic on a privacy-related topic. Rather than relying on forum guesses, she should check the Trust Center and the Commercial Terms for both the background she needs and the way to reach Anthropic with her question.